**`rm` and `rmdir` under Claude Code sandbox auto-allow**

The `rm` and `rmdir` commands get special handling in Claude Code's Bash sandboxing, the feature where the operating system limits where Claude's shell commands write and which hosts they reach. Auto-allow approves most sandboxed Bash commands with no prompt, but a top-level `rm` or `rmdir` aimed at a recognized critical path is an exception. Claude Code can still ask about such a command or block it, even though it runs inside the sandbox.